Last month was messy for an online clothing boutique: one unusually large order, several returned sweaters, and a discount week that the owner mentions in passing. The inventory-planner skill in Anthropic's small-business plugin tells Claude how to treat each of these when working out velocity, the units sold per day.

A bulk or wholesale order well outside the normal order size distorts the window it lands in, so Claude identifies it, reports it, and offers both numbers, with and without it. Returns are netted out of the period in which the items were sold, not the period in which they came back. A period with a discount running is not a baseline, so those periods are marked if promotion data is available. If that data is unavailable and the owner mentions a sale, as she did, Claude asks her about it.